An IT director at a publishing group has to present a timeline for bringing Claude Enterprise to her staff. Her draft has two boxes, "install" and "done," and she suspects the steering committee will ask what happens once people have access.

The enterprise admin guide gives her the structure she is missing. It describes a Claude Enterprise rollout in four phases: technical setup, launch, enablement, and scaling adoption. Technical setup is only the first of the four, so her plan gains three more stages after it. She can open the guide from Claude Academy's "Set up and govern Claude Code" page, where it appears under "Plan your rollout," and then label her timeline with the four phase names in that order.